A build job for a wedding-planning agent on Claude Fable 5.1 runs a script over recorded test conversations, and it has started failing. The log holds a line marked `!`, which a teammate proposes to filter out as noise.

That line should stay. The script is `prefix_diff.py`, which checks captured requests against the rules of preserved thinking, the feature of Claude Fable 5.1 that validates replayed `thinking` blocks. Its `!` chain line, printed as `CHAIN-BREAK`, is a break rather than a warning, and it is counted in the script's exit status. It fires when turns already sent return with their thinking blocks changed in a way the API rejects, such as a block removed from the middle of the sequence or blocks reordered. Summarized messages that were not removed trigger it as well. The team should check its thinking-block filtering and its summary step for those causes.